**`tunnel_created` (Claude Compliance API activity)**

`tunnel_created` is the activity type that `GET /v1/compliance/activities` returns when an MCP tunnel was created. The `TunnelCreated` object identifies the tunnel with `tunnel_id`. It may also include `tunnel_token_id`, the id of the tunnel token that was issued with the tunnel and returned once in the create response. That optional field is set only when creating the tunnel also issued its token; it is absent for a tunnel whose token is revealed separately.